A sales engineer keeps arriving at client meetings with slides and mockups, and he wonders whether faster internal development ever reaches customers. According to Anthropic's Claude Enterprise case study, it did at League, a healthcare company that rebuilt its work around Claude. League delivered one customer implementation two months ahead of schedule. When a health plan needed a more streamlined way to coordinate non-emergency medical transportation across tens of thousands of member requests, League designed and built a working demo agent in days. Dan Galperin, League's CTO and co-founder, described the change: "Before, we would show up with a PowerPoint or a Figma prototype. Now we're showing up with the working prototype."